A plugin skill in Claude Cowork, such as `/pipeline-review` from the Sales plugin, is a starting point. Users can customize it with their own practices and expertise, or save the work they have done as a skill of their own. Either route takes a few minutes of conversation, using a prompt like this:

```
Make what we've done in this task so far into a skill, or edit the /pipeline-review skill with my feedback.
```

From then on, the skill runs with the user's standards.